**Q: I assume the Cortellis Regulatory Intelligence connector gives Claude a whole set of separate tools, one for searching, one for tracking changes and so on. How many are there?**

There is just one. The Tools list on the Claude marketplace page for Cortellis Regulatory Intelligence, the connector by Insira, has a single entry:

```
Cortellis_Regulatory_Intelligence_Agent
```

No separate search or change-tracking tool appears in that list. The listing does describe several things users can do with the connector, which it also calls the Cortellis Regulatory MCP: ask natural language questions, access subscribed and licensed content, navigate complex guidances, and track regulatory changes within Claude. Even so, `Cortellis_Regulatory_Intelligence_Agent` is the only tool it names.